**The SOX controls documentation prompt for Claude Cowork**

This prompt, used in Claude Cowork with a working folder that holds the walkthrough notes and templates, drafts SOX controls documentation:

```
Here's how this process runs. Write the process narrative in our standard format, build the risk and control matrix mapping each risk to its control, owner, and frequency, and draw the flowchart. Flag any step where a control looks missing or a segregation of duties issue shows up.
```

It asks for three documents and for a review of the steps. Claude returns the narrative, the matrix and the flowchart, and it points out apparent control gaps and segregation of duties issues.